**Q: I've run plenty of IT evaluations, so I assume the ROI case for an AI pilot comes down to projected savings versus technology spend. Is that how Anthropic frames it?**

A: That is narrower than Anthropic's framing. The Enterprise AI Transformation Guide makes evaluating potential pilots against clear ROI (return on investment) the first of its two critical guidelines for choosing a pilot, and it lists several things to measure. Business impact should be expressed in specific terms such as cost reduction or time savings. Alongside that, the guide says to measure technical feasibility and user receptivity or process disruption. Resource requirements count too, and these include implementation effort as well as technology costs.